Priya runs infrastructure for a logistics company and keeps her team's Anthropic setup in Terraform. She wants her configuration to read the details of an existing skill without creating anything new.

The Anthropic Terraform provider, installed from `anthropics/anthropic`, offers the `anthropic_skill` data source for this. A data source is a Terraform block that reads something. This one reads a skill and takes two arguments, both optional. The first is `skill_id`, a String holding the skill's unique identifier. The second is `find_one_by`, a nested set of attributes that acts as a filter. Priya already knows which skill she wants, so she passes its identifier:

```hcl
variable "skill_id" {
  type = string
}

data "anthropic_skill" "routing" {
  skill_id = var.skill_id
}
```

She also notes that the provider is in public beta, so breaking changes may later require updates to her configuration.